`Message` is the struct that represents one turn of the conversation, in the form the Anthropic Messages API takes it, in the Rust MCP (Model Context Protocol) client tutorial from docs version 2026-07-28. Its `role` is `"user"` or `"assistant"`. Its `content` is deliberately a list of raw `serde_json::Value` blocks, not typed ones, so assistant content, signed thinking blocks included, is returned to the API unchanged.

```rust
#[derive(Serialize, Clone)]
struct Message {
    role: &'static str,
    content: Vec<Value>,
}
```